**Inspecting versus changing configuration with the nCino MCP**

The nCino MCP, a connector that lets Claude work with an nCino environment, treats looking at configuration and altering configuration differently. The comparison below follows its Claude marketplace listing.

| | Inspecting | Changing |
|---|---|---|
| What is covered | Configuration such as Apex classes, flows, FlexiPages, validation rules, feature flags and system properties | Feature flags or system properties |
| Stated limit on where | None given in the listing | Registered sandbox orgs only |
| Safeguard described | None given in the listing | The tool that runs changes is annotated as destructive |

The list of things Claude can inspect is wider than the list of things it can change. Apex classes, flows, FlexiPages and validation rules appear among the items to inspect, while the changes that the listing names concern feature flags and system properties. Those two kinds of setting appear on both sides.

The destructive annotation is a label on the tool that runs configuration changes. Its purpose is to let the user's AI client require approval first, so whether approval is demanded is a matter for the client.

Both kinds of work pass through the same small interface. The connector has two tools, `execute` and `search`, which discover and invoke nCino's underlying capabilities. Because capabilities are found through these tools, new ones become usable with no reinstall of the connector.